Last week a team behind an invoice extraction service shipped one large commit that added caching, trimmed the system prompt and lowered effort on its Claude API calls. Spend fell, accuracy fell too, and nobody can say which change did what.

Claude API cost work goes better with one diff per lever, a lever being a single cost-saving change. Separate diffs make a revert clean and let each effect be attributed to its cause.

The team splits the commit into three. After applying each diff, they re-run the eval (their fixed set of scored test requests) that covers the traffic class the lever touches, and they read pass rate and cost per task together. The comparison point moves forward as they go. Only the first lever is compared with the original baseline; each later lever is compared with the previous configuration that was kept.